**Three Features of Cloverleaf for Claude, Compared**

The Cloverleaf integration for Claude offers three things that a user can do with personality assessment data. They differ in how many people they concern and in what they produce.

| Feature | Who or what it concerns | What the user gets |
|---|---|---|
| Organization search | Any colleague, within what the user is already allowed to see in Cloverleaf | That colleague's personality and coaching profile |
| Relationship dynamics | Two to four people in a specific situation | An interactive card |
| Coaching plan | A topic from the user's conversation | An ongoing Cloverleaf coaching plan |

Search is centered on an individual. The user searches their organization and opens a colleague's profile, and the results never extend beyond the people and insights that the user's Cloverleaf permissions already allow.

Relationship dynamics concern a small group and are tied to a particular situation. The interactive card addresses three questions: where the people align, where they may clash, and what each person needs. The group has at least two members and at most four.

The coaching plan begins from a topic that came up while talking with Claude. One click starts it, and the plan is ongoing.

Six tools come with the integration. Two have names beginning with "fetch": `fetch` and `fetchUserPersonalityDynamicsPairs`. Two begin with "render": `renderCoachingFocus` and `renderRelationshipDynamics`. The remaining two are `search` and `startCoachingPlan`.